**Anthropic SDK spans print fine in my terminal. How do I get them into our observability platform?**

Swap the exporter. The console exporter only prints spans, so replace it with an OTLP exporter pointed at your observability platform. The Anthropic SDK emits spans inside your application, and your application's OpenTelemetry exporter is the piece that delivers them, which is why this change happens in your OpenTelemetry setup and your Claude calls stay as they are. Exporter setup differs by language. The OpenTelemetry docs have exporter pages for Python, TypeScript, .NET, Go, PHP, Ruby and Rust, and an SDK configuration page for Java.